**Q: Which dates go on the calendar after a subpoena triage?**

The subpoena-triage skill in Anthropic's litigation-legal plugin tells Claude to calendar four deadlines and treats this as an immediate action item. The first is the response deadline under the forum's researched rule; if more time is needed, the skill notes that a meet-and-confer to extend it is standard. The second is the objection deadline under the federal or state rule plus any local variant. The third is the production date, which applies if no objections succeed. The fourth is the motion-to-quash window, where timing is critical if the company pursues that path.